A sales rep at a solar installer stops Grace in the hallway: he built a skill for drafting site-visit summaries, asked to publish it for the whole company, and wants to know who decides. Grace, an Owner of the company's Claude Team organization, had been collecting such asks in a chat thread.

Claude gathers them in **Requests**. On Team and Enterprise plans, the **Requests** tab of **Plugins & skills** in **Organization settings**, or the **Requests** page when the settings show a **Library** group, lists the plugins and skills that members have asked to publish to the organization. Grace opens https://claude.ai/admin-settings/skills?tab=requests, finds the rep's skill, and approves or denies it there. The switch that governs members publishing to the organization sits elsewhere, on the **Policy** tab of **Plugins & skills**.